**Q: I read that Gumroad's shipping pace went up 300% with Claude. That means three times as fast, right?**

It means four times as fast. A 300% increase adds three times the original amount on top of the original, so one becomes four. Sahil Lavingia, founder and CEO of the creator e-commerce platform Gumroad, spelled this out in Anthropic's case study on the company: "Quantitatively, the team has increased our shipping pace by 300% — shipping 4 commits in the time it took to ship 1." A commit is a recorded set of changes to a codebase, and it is the unit Lavingia used to express the pace. The figure is his own report of what Gumroad's team achieved after integrating Claude.